`uv run mcp_client.py` tests the Python MCP client on its own in the Claude Academy course "Introduction to Model Context Protocol". The client file has a simple test harness at the bottom, which is set to call `list_tools()` and print the result:

```python
async with MCPClient(
    command="uv", args=["run", "mcp_server.py"]
) as client:
    result = await client.list_tools()
    print(result)
```

Running the file directly connects to the Model Context Protocol (MCP) server and prints the available tool definitions, including their descriptions and input schemas.